**I assumed all three versions from `/investigation-summary` in the claude-for-legal employment plugin were cut down about equally, just addressed to different readers. Is that how it works?**

No, the versions differ in depth. The `/investigation-summary` skill in Anthropic's Employment Counsel plugin (`employment-legal`) drafts from a privileged investigation memo, and how much it carries over depends on the audience. A summary for HR contains no privilege analysis. One written for leadership stays high-level. A briefing for outside counsel includes full context. The audience argument (`hr`, `leadership` or `outside-counsel`) therefore decides what kind of content the draft holds, and it does more than change the addressee.